**Short-answer exam with model answers: workspace and organization permissions**

*Topic: predefined IAM roles in Claude Models on Google Cloud (Anthropic managed).*

**Question 1. Describe how the three roles relate, and where they are granted.**

All three are granted on the Google Cloud project, and each contains the one before it. `roles/claude.viewer` (Claude Viewer) is read-only and holds every `get` and `list` permission on workspace resources. `roles/claude.user` (Claude User) can also create and change those resources. `roles/claude.admin` (Claude Admin) further holds the permissions checked on the Anthropic organization.

**Question 2. What is an organization-level route, and which predefined role relates to it?**

It is a route that acts on the whole Anthropic organization rather than on one workspace. Only `roles/claude.admin` has the permissions that are checked on the organization.

**Question 3. A support bot uploads files, counts tokens, sends messages and manages Claude Managed Agents resources. Name the smallest predefined role that works, and write the grant.**

`roles/claude.user` includes all four activities, along with managing batches and skills. The viewer role falls short because it is read-only, and the admin role is more than the bot needs.

```bash
gcloud projects add-iam-policy-binding my-project-id \
  --member="serviceAccount:my-app@my-project-id.iam.gserviceaccount.com" \
  --role="roles/claude.user"
```

**Question 4. An analyst with `roles/claude.viewer` wants only to look around in the Claude Console. Is read-only access enough?**

No. Opening the Claude Console takes `roles/claude.admin` on the project when choosing among the predefined roles. Neither Claude Viewer nor Claude User grants it, whatever the person plans to do once inside.